**Shared company profile versus plugin practice profile**

Setup of the corporate-legal plugin in Anthropic's claude-for-legal repository involves two profiles, and the cold-start-interview skill keeps their contents apart.

| | Shared company profile | Corporate-legal practice profile |
|---|---|---|
| Location | `~/.claude/plugins/config/claude-for-legal/company-profile.md` | `~/.claude/plugins/config/claude-for-legal/corporate-legal/CLAUDE.md` |
| Template | `references/company-profile-template.md` in the plugin root | `${CLAUDE_PLUGIN_ROOT}/CLAUDE.md`, used as the section scaffold |
| Reach | Read by the other legal plugins | Specific to this plugin |

The shared file holds nine kinds of company information: practice setting, company name, industry, what the company sells, size, jurisdictions, regulators, risk appetite and escalation names. Once the file exists, those questions should not be asked again. Questions such as playbook positions, review framework, house style and supervision model belong to each plugin separately.

Claude's instructions for the shared file depend on whether it is there. An existing profile is read and shown back in one line: "You're [name], [practice setting], at [company], [industry], operating in [jurisdictions]. Right? (Or say 'update' to change the shared profile.)" The company questions are dropped only if the user confirms. A missing profile means corporate-legal is the first plugin this user has set up, so Claude asks the company questions, saves the answers to the shared file so that other legal plugins can skip them, and moves on to the plugin-specific ones.

A third file appears for deals. Running the skill with `--new-deal` writes per-deal context to `~/.claude/plugins/config/claude-for-legal/corporate-legal/deals/[code]/deal-context.md`.